"Where's the read-only box?" asks the developer of a plant-identification app. She wants a credential for a script that only lists workspaces, and the Claude Console form offers no permissions to tick.

She hasn't missed anything. An Admin API key is the credential a program uses to manage and report on an organization, and the Console version has no scopes (individual permissions) to choose. Any program holding a Console Admin API key can manage the whole Claude Console organization where the key was created, so her listing script would carry that full reach.

She may be remembering Claude Enterprise, where organizations are managed on `claude.ai` instead of `platform.claude.com`. An Enterprise Admin API key reaches only what its scopes allow. Her organization lives in the Claude Console, so she should treat the key as organization-wide and store its secret in a secrets manager.